The Teamtailor plugin for Claude has tools for todos, meetings and account structure in Teamtailor. Three manage todos, two retrieve meetings, and two list account structure, in that order below:

```
create_todo
complete_todo
delete_todo
get_meeting_event
get_meeting_event_transcript
list_custom_fields
list_departments
```

These seven are part of the longer tool list on the plugin's Claude marketplace listing.